**Feature audit before leaving 0.20.0**

*What should I look for in our usage before redeploying an older self-hosted Claude Managed Agents release?*

Check five features, and handle each while 0.20.0 is still running:

- **Advisors:** remove the session advisor from agents that have one.
- **Long Claude Haiku 4.5 sessions:** when returning to 0.16.x or earlier, finish needed tasks, because a session with more than 200,000 tokens of history ends permanently at its next turn.
- **`multiagent_20261001`:** change the type to `coordinator`, or remove `multiagent` if the agent has no subagents.
- **Async tools:** let those sessions finish, then archive them.
- **Files API:** stop giving agents work, let sessions finish, download outputs, then stop sending `self-hosted-files-2026-12-09`.

Scheduled deployments can stay as they are, but they won't run until you upgrade again.